**Q: What is Claude Code on the web, and where do my signing keys end up if I use it?**

Claude Code on the web, which Anthropic released on October 8, 2025, lets you run Claude Code in the cloud. Each session executes in an isolated sandbox where Claude Code has full access to its server. Your signing keys stay outside that sandbox: Anthropic designed it so that sensitive credentials, such as git credentials or signing keys, never enter the sandbox environment. According to Anthropic, this keeps the user safe from further harm even if the code running in the sandbox is compromised.